**`structured_output` and `session_id`**

`structured_output` is an output of the Claude Code Base Action (`anthropics/claude-code-base-action@beta`) holding a JSON string with structured output fields. It applies when the `--json-schema` flag is provided in `claude_args`, the input that passes arguments directly to the Claude CLI. `session_id`, another output of the same action, is the Claude Code session ID, and it can be used with the `--resume` flag to continue the conversation from that run.